**One-time cards in Claude Duet purchases**

A one-time card is what Claude Duet pays with whenever it buys something through Link, Stripe's digital wallet. The card is scoped to the merchant and the amount, and it works only for that single purchase. Every purchase uses such a card, after the user has approved the amount in the Link app. Claude Duet is a research preview for Pro and Max plans in the US, and Link requires a US payment method.